A scrum master at a software vendor is asked whether features have shipped any faster since the developers began working with coding agents. He needs a way to answer with delivery data instead of impressions.

Two measures in Anthropic's guide "Scaling agentic coding across your organization" fit the question. The first is sprint throughput. According to the guide, teams with mature DevOps practices correlate agentic coding adoption with feature delivery speed, so this measure is tied to teams that already have such practices. The second is time-to-completion, which tracks how long standard tasks take before and after adoption. To apply it, the scrum master picks tasks that his team performs routinely, finds how long they took before the agents arrived, and compares those durations with the current ones.